To see when an owned domain expires, switch its auto-renewal on or off, look at its details, or view and change its nameservers, a customer of the Muumuu Domain registration service can ask an AI in conversation. These management tasks for existing domains are supported by a Claude marketplace plugin from GMO Pepabo called MuuMuu Domain.